Usage credits can be what pays for third-party tool use on a paid Claude subscription. Anthropic may, at its discretion, allow paid subscribers who have enabled usage credits to use certain third-party tools to access Anthropic services included in paid subscription plans. It reserves the right to draw that use from usage credits rather than from subscription limits, and the user is responsible for any usage credit charges that result.